**What does the Pipedrive connector for Claude actually do?**

It links Claude directly to Pipedrive, a CRM (customer relationship management system, where a sales team keeps its deals and contacts). The connector appears in the Claude marketplace, and its listing describes it as a way to find deals, update records, manage activities and work with live CRM data using natural language. In practice, a salesperson asks Claude in ordinary words to look up customer information or change a record, and the everyday sales task gets done without switching between applications.